`budget`, passed at session creation in the Python SDK, is the object that defines a Claude Managed Agents session budget. Its `type` is always `"limit"`, and `max_list_cost` carries the cap on list cost, meaning the session's consumption priced at public list rates.

```python
session = client.beta.sessions.create(
    agent=AGENT_ID,
    environment_id=ENVIRONMENT_ID,
    budget={
        "type": "limit",
        "max_list_cost": {"amount": "2500", "currency": "USD"},
    },
)
```

Amounts are expressed in cents, so the `"2500"` shown here limits the session to $25.00.